A perfect score is the condition Thariq Shihipar of Anthropic sets for himself before merging a change. His reasoning is that diffs from a long session reveal what happened only lightly, since a lot of the resulting behavior rests on code paths that already existed. To close that gap he has Claude brief him with plenty of context and then test him on the change. "A field guide to Claude Fable 5: Finding your unknowns" (July 6, 2026) lists this practice as quizzes.